**Pipes and redirects in a hook command**

*I need `&&` and a redirect in my Claude Code hook. What interprets the command string, and how do I make sure those work?*

Leave out the `args` field. A command hook without `args` runs in shell form, where the whole `command` string is handed to a shell: `sh -c` on macOS and Linux, Git Bash on Windows, or PowerShell when Git Bash isn't installed. The `shell` field lets you choose explicitly. That shell tokenizes the string, expands variables, and interprets pipes, `&&`, redirects, and globs.

```json
{
  "type": "command",
  "command": "/path/to/lint-check.sh && echo 'lint passed' >> ~/lint.log"
}
```

Adding `args` would switch the hook to exec form, which spawns the executable with no shell, so none of those features would be interpreted.